Some egress proxies demand a freshly issued `Proxy-Authorization` header for each connection. Claude Code 2.1.238 addressed them with `--proxy-authorization-command` and `--proxy-authorization-file`. The release also covered the case where a runner receives SIGTERM while sessions are attached: `--defer-shutdown-max-min <minutes>` has it continue serving them, park whatever remains once the given minutes pass, and exit. All three flags belong to `claude self-hosted-runner`.